Square brackets appear at two levels when a Claude message batch is built with the Anthropic C# SDK, and both are C# collection expressions. The outer pair encloses the `Requests` of `BatchCreateParams`, filled with target-typed `new() { ... }` entries. The inner pair encloses `Messages` within each request's `Params`. What the user says goes into that inner list, as the `Content` of a `UserMessageParam`.

```csharp
new BatchCreateParams
{
    Requests =
    [
        new()
        {
            CustomID = "req-1",
            Params = new()
            {
                Model = "claude-opus-5-6",
                MaxTokens = 1024,
                Messages = [new UserMessageParam { Content = "Hello" }],
            },
        },
    ],
}
```